**Report Writer subagent in the Multi-Agent Research System demo**

The Report Writer is the last subagent, meaning a helper agent with a delegated task, that the Lead Agent spawns in the Multi-Agent Research System, the Python `research-agent` demo in `anthropics/claude-agent-sdk-demos`. It creates the final PDF reports, with visuals embedded in them, and places them in `files/reports/`. Five tools are assigned to it: `Skill`, `Write`, `Glob`, `Read` and `Bash`.